**144 and 110 columns: when the changes pane appears unasked**

Someone who has never made a choice about Claude Code's changes pane needs a 144-column terminal for it to appear unprompted; someone who kept it open earlier needs 110, and someone who closed it is not shown it. The trigger is the session's first successful edit by the main loop, never a subagent's edit or a shell command. File checkpointing must be on and the fullscreen layout must dock the pane. A surface that reports no layout, or a session begun outside any repository, gets no automatic opening. These rules come from the `diff` mod behind `/diff`.